**Trimming an overgrown instruction file**

Yuki inherited a repository whose checked-in `CLAUDE.md`, the project's instruction file for Claude Code, lists every folder and dependency. Her local `CLAUDE.md` repeats half of it. She suspects much of the text is dead weight but cannot tell what is safe to cut.

Running `/doctor` at the Claude Code prompt includes a review of these files. The checkup looks for local `CLAUDE.md` files that duplicate checked-in ones, and for checked-in `CLAUDE.md` content that Claude could derive from the codebase itself.

For the always-loaded guidance that remains, Claude offers to migrate it into skills and nested `CLAUDE.md` files that load on demand. Yuki stays in control throughout, because Claude reports its findings and asks for confirmation before changing anything.